An editor checking a business newsletter finds a line about the size of a well-known startup accelerator's portfolio and needs a dated figure with a clear attribution. Anthropic's article "How three YC startups built their companies with Claude Code," dated November 17, 2025, gives one for Y Combinator. According to that article, Y Combinator, a startup accelerator, had launched over 5,000 companies since 2005, with a combined valuation of over $800B. The household names it cited among them were Airbnb, Stripe and DoorDash. Both numbers are floors ("over"), and the valuation is a combined total across the companies, so the editor should keep that wording and attribute the figures to Anthropic's November 2025 article.